A chat application may collect two inputs from a person before Claude has replied, leaving two `user` entries back to back in the history. There is no need to merge them yourself or to insert an assistant message between them. The Claude API allows consecutive same-role messages in the `messages` list and combines each such run into one turn.